**Q: I'm about to connect our first gateway in Claude Tag. What does the connection check actually send, so I can get our endpoint ready? It currently redirects the root URL.**

The check runs only against an HTTPS host with no path. The console sends two `POST` requests to the address, each with an empty body and a test token. It doesn't follow redirects, so your gateway needs to answer those requests at the registered host itself. Allow up to a minute for the check to finish.

Avoid rerunning it over and over while you debug. The console refuses a check that runs many times in quick succession, and it tells you how long to wait before trying again.